Four shell settings belong in the Dockerfile of a custom sandbox image for self-hosted Claude Managed Agents workers: `histchars`, `HISTFILE`, `INPUTRC`, and `TERMINFO`. An empty `histchars` stops `!` from referring to command history, `HISTFILE=/dev/null` removes the history file, `INPUTRC` names a file that disables completion, and `TERMINFO` locates the terminal description `d/dumb`. Add these lines ahead of any `USER` line. The `/etc/terminfo` path applies to Alpine with `bash` installed.

```dockerfile
ENV histchars=
RUN printf '\nset disable-completion on\n' >> /etc/inputrc
ENV INPUTRC=/etc/inputrc TERMINFO=/etc/terminfo HISTFILE=/dev/null
RUN test -r /etc/terminfo/d/dumb
```